**Q: I remember hearing that Claude Opus 5 with an advisor topped Anthropic's coding results. Did the advice cut the main model's spending enough to matter?**

It covered about half of its own price. In the August 2026 runs of Anthropic's internal agentic-coding benchmark, Claude Opus 5 was the executor, doing the work, and a pre-release snapshot of Claude Fable 5.1 was the advisor it consulted. The executor's cost per attempt came in $1.26 USD below that of Claude Opus 5 working alone at its default effort. Consultations added $2.47 USD per attempt. At a total of $6.21 USD per attempt, the pairing was the most accurate configuration Anthropic had measured at that point.